Consider a company that already manages its keys in Azure Key Vault and uses Claude Enterprise. It can create its Claude encryption key there, just as a company on Claude Platform could. Google Cloud KMS and AWS KMS are equally open to organizations on these two products. The key is used by customer-managed encryption keys (CMEK), under which Anthropic encrypts certain stored data at rest while the company keeps control of the key.